Samir is teaching a workshop on text classification, and a participant asks what score pure guessing ought to get and whether the result will land exactly there. Samir turns to the Claude Cookbook guide "Classification with Claude" (May 19, 2024), which sorts insurance support tickets into 10 categories. With 10 categories, random guessing is expected to reach roughly 10% accuracy. The guide's baseline, written in Python, picks from `labels`, the list of category names:

```python
import random

def random_classifier(text):
    return random.choice(labels)
```

In the guide's sample run, this classifier scored 0.16 accuracy on the 68 test examples. The expected figure and the observed figure are therefore different numbers: about 10% by chance, and 16% in that particular run. Samir tells the class to treat this result as the lower bound that a real Claude-based classifier should significantly outperform.